In Anthropic's Enterprise Frontier Safeguards (EFS) CloudFormation template for a customer-held Amazon S3 bucket, `OnlyThisStacksAnthropicRoles` denies `s3:*` on the bucket and its objects to roles named `anthropic-efs-*` in any account, unless the role is in the bucket's AWS account and carries this stack's RoleDigest (the 20 characters that make the stack's role names its own):

```yaml
ArnLike:
  aws:PrincipalArn: {"Fn::Sub": "arn:${AWS::Partition}:iam::*:role/anthropic-efs-*"}
ArnNotLike:
  aws:PrincipalArn: {"Fn::Sub": "arn:${AWS::Partition}:iam::${AWS::AccountId}:role/anthropic-efs-${RoleDigest}-*"}
```

Its companion, `NoAnthropicRoleUnderAPath`, denies `s3:*` to any role matching `role/*/anthropic-efs-*`, which covers such roles placed under a path.